**Q: I've been staring at an empty server log for a while now. My Zoom Team Chat bot gets no webhooks at all on my local setup. What should I go through?**

The Team Chat troubleshooting guide in the Zoom plugin for Claude, from Anthropic's knowledge-work-plugins repository, gives a five-point checklist. Confirm that ngrok is running (`ngrok http 4000`), that the Bot Endpoint URL in Zoom Marketplace matches the ngrok URL, that your server is running (`node server.js`), that the slash command is configured in Zoom Marketplace, and that the bot is installed in your account. To test, type the bot's slash command in Zoom Team Chat; a webhook should then appear in the server logs:

```bash
/yourbot test
```